Resources that seldom change can be kept as files beside the rest of a project, and Claude API agents and environments are of that kind. Their files go under `agents/` and `environments/` in the repository, with `claude-lock.json` alongside them, and a terminal is the place to inspect or debug them. Syncing can be done by hand or left to CI, and in both cases the Anthropic CLI command is the same:

```sh
ant apply
```